`phone:read:fax_log` is the granular OAuth scope for the Zoom Phone endpoint "Download fax file", offered unsuffixed, with `:admin` and with `:master`. Despite its name, it is not the scope listed for "Get fax log details". The Zoom plugin's reference in anthropics/knowledge-work-plugins assigns that endpoint `phone:read:list_fax_log:admin` or `phone:read:list_fax_log:master` instead.

```
phone:read:fax_log
phone:read:fax_log:admin
phone:read:fax_log:master
```